Defending a configuration choice, judging how costly it would be to reverse, and foreseeing its effect on other settings are skills that a Claude Enterprise rollout lead can learn for all five rollout decisions, namely Structure & Identity, Access, Governance, Spend, and Visibility. Comparing the options for each decision is part of the same training. These are stated learning goals of the Claude Academy course "Deploying Claude Enterprise with Confidence."